**Claude Tag in Slack: Working indicator, Stop button and guest notices**

Claude Tag gained several Slack features in the Claude Code 2.1.280 release of September 22, 2026. Claude's threads in channels received Slack's native Working indicator, Stop button and thread title. The indicator stays up until Claude finishes, and Stop interrupts the task. The release also added a short notice in the channel, shown when a guest joining, or the last guest leaving, changes how Claude responds there under a Restrict or Channel only guest setting.